**`httpx2.Timeout(10, connect=2)` on the token refresh call**

`httpx2.Timeout(10, connect=2)` allows up to 2 seconds to connect to `auth.claude.com` and 10 seconds for an answer. Anthropic's Python sample for refreshing a Linked billing customer's OAuth token (Claude Platform OAuth is a beta service) passes it to every refresh POST. The `httpx2` package comes with the Anthropic SDK. Don't add automatic retries around this call, because a late retry ends the customer's link.

```python
import httpx2  # comes with the Anthropic SDK

TOKEN_URL = "https://auth.claude.com/v1/oauth/token"
REQUEST_TIMEOUT = httpx2.Timeout(10, connect=2)

response = httpx2.post(TOKEN_URL, json=request, timeout=REQUEST_TIMEOUT)
```

`request` is the dictionary of refresh fields.